Omar chairs a committee planning a conference. By Friday, decisions about venues and speakers are scattered across dozens of Slack threads, and members who were away keep asking what they missed.

Claude Tag's weekly channel digest gives the channel a single place to see what happened. It is a routine, meaning standing work that Claude runs on a schedule, and it posts one recap at the end of each week. Omar sets it up in the planning channel:

```text
@Claude every Friday at 3pm Eastern, post a digest of this week in this channel: what got decided, what's still open, and anything waiting on someone.
```

The three items after the colon tell Claude what the recap should contain. Omar can pick a different day or hour, and he names the timezone either way, since Claude Tag schedules run in UTC.